**Which Claude capabilities support interactive, personalized experiences**

Building an interactive system or tailoring an experience to each user draws on particular strengths of Claude. An answer pointing to multimodal input and tool use or function calling was graded incorrect on this question in the Claude Cookbook's retrieval augmented generation guide (July 2, 2024, recorded on Claude 3 models). The expected answer named two other capabilities: text analysis, covering sentiment and user preferences, and question answering.